**A stray `owners` key versus a `bin/` directory**

Two plugin flaws get different treatment when the Plugins API for Claude Enterprise validates a marketplace. An unrecognized top-level key in `plugin.json` produces a warning, listed under `plugin_warnings`:

```json
{
  "name": "release-notes",
  "warnings": [
    {
      "message": "plugin.json has unrecognized top-level keys: owners",
      "error_code": "marketplace_sync_plugin_unrecognized_keys"
    }
  ]
}
```

A top-level `bin/` directory means synchronization would skip the plugin, so it lands in `plugin_errors` as `{name, error, error_code}` with `marketplace_sync_bin_directory_not_allowed`. Only the second flaw blocks `valid: true` on the `plugin_marketplace_validation_report`, which requires a well-formed `marketplace.json` and no plugin errors.